**`content_sha256` in `anthropic_beta_memory`**

`content_sha256` is a read-only attribute of the Anthropic Terraform provider's `anthropic_beta_memory` data source. Its value is the SHA-256 digest of the memory's UTF-8 `content` bytes, written as 64 lowercase hex characters. The server applies no normalization to the content. As a result, a client can compute the identical hash locally and use it for staleness checks or as the value of a `content_sha256` precondition on update.